`AUTHRET_SUCCESS`, `AUTHRET_KEYORSECRETEMPTY`, `AUTHRET_JWTTOKENWRONG` and `AUTHRET_OVERTIME` are authentication codes 0 to 3 for the Zoom Meeting SDK for Windows, as the Zoom plugin's checklist lists them in Anthropic's knowledge-work-plugins repository. Code 0 is success. Code 1 means that the JWT token or app secret is empty. Code 2 means an invalid JWT format or signature, so regenerate the token and verify the app credentials. Code 3 means that the JWT expired, so regenerate it with a fresh timestamp.